**We allowlisted our Claude for Government host, chat works, and web search is turned on for the organization. Why does one user's Web Search still show as not connected in Claude Desktop?**

Allowing the host isn't always enough. Claude Desktop reaches web search on your Claude for Government host over HTTPS. A firewall or secure web gateway on that user's network path that filters traffic by application can classify the connection as Model Context Protocol (MCP) traffic and block it, even though the host is allowed. The pattern is the one you describe: chat works, **Web Search** shows as not connected under **Plugins > Connectors** (**Customize > Connectors** on earlier versions of the app), and **Connect** fails.